**Reference note: credential cleanup for an Argo CD install of a Claude Enterprise MCP tunnel**

An Argo CD install of the MCP tunnel stack follows the Helm removal instructions, with a few differences. At the stop step, automated sync is turned off first, the scale-to-zero and wait commands run without `helm uninstall` or its preceding `&&`, and the install's Application is deleted once the pods are gone. A `kubectl apply` install skips the uninstall too, and its manifests' resources are deleted from the cluster at that point.

Credentials are deleted later, after an Owner has archived the tunnel. They live in Kubernetes Secrets. Setup stores the certificate authority (CA) and server certificate in `mcp-tunnel`. The others are ones you created: `tunnel-connect` for the connect token, `tunnel-setup` for the setup token, `tunnel-ca` for your own CA and `tunnel-tls` for your own server certificate. Names shift when a connect token or your own CA is replaced, so start from the live list:

```bash
kubectl -n mcp-tunnel get secrets
```

Edit the delete command to include every Secret you found for the install, then verify:

```bash
kubectl -n mcp-tunnel delete secret mcp-tunnel tunnel-connect
kubectl -n mcp-tunnel get pods,secrets
```

Renewal pods that stay on Argo CD may still be listed, but nothing else from the install should be. A failed setup Job, or pods from it, is removed with its objects by name:

```bash
kubectl delete job,sa,role,rolebinding,netpol -n mcp-tunnel \
  --field-selector metadata.name=mcp-tunnel-setup
```

Where Argo CD leaves an object behind, remove the finalizer `argocd.argoproj.io/hook-finalizer` from it, using `kubectl edit` for example.